Priya is debugging a Model Context Protocol (MCP) server that migrates a customer database. Her server sends status updates, but the client cannot match them to its request. She had copied the request's layout and nested the identifier inside `_meta` in her outgoing messages too.

In MCP specification version 2026-07-28, the progress token lives in different places in the two directions. The client's request carries it in `params._meta`, while the server's progress notification carries it directly in `params`. A complete notification looks like this:

```json
{
  "jsonrpc": "2.0",
  "method": "notifications/progress",
  "params": {
    "progressToken": "abc123",
    "progress": 50,
    "total": 100,
    "message": "Reticulating splines..."
  }
}
```

Here `"abc123"` repeats the token from the client's request, `50` out of `100` describes how far the work has come, and `message` is readable text. Moving `progressToken` up beside `progress` gives her notifications the specified shape.